# Code review: a first Anthropic API request in Python

A learner submitted this notebook cell, written for the Anthropic Python SDK (`anthropic<1`). An earlier cell created `client` as an `Anthropic` instance and set `model = "claude-haiku-4-5"`.

```python
ANTHROPIC_API_KEY = "your-api-key-here"

message = client.messages.create(
    model=model,
    messages=["What is quantum computing? Answer in one sentence"]
)
```

**Comment 1: move the key out of the notebook.** A key written in code can be committed to version control by accident. Create a `.env` file in the notebook's directory, put `ANTHROPIC_API_KEY="your-api-key-here"` in it with the real key, and delete the line from the cell. List `.env` in `.gitignore` every time you use this arrangement.

**Comment 2: a required argument is missing.** `client.messages.create()`, the core function for sending requests to Claude, needs three parameters. This call names the Claude model through `model` and passes the conversation history through `messages`, but it omits `max_tokens`, the limit on response length.

**Comment 3: the message has the wrong shape.** An item in `messages` is a dictionary, and this one is a plain string. Put the text under `content` and add a `role`, which is either `"user"` or `"assistant"`. A question typed by a person takes `"user"`.

With the key moved and the last two comments applied, the cell becomes a complete basic request:

```python
message = client.messages.create(
    model=model,
    max_tokens=1000,
    messages=[
        {
            "role": "user",
            "content": "What is quantum computing? Answer in one sentence"
        }
    ]
)
```